# Conditional or unconditional delete? Choosing how to remove a memory on Amazon Bedrock

Delete a Memory, a beta endpoint of the Claude API on Amazon Bedrock, removes one memory from a memory store. It can work in two ways, and one optional query parameter, `expected_content_sha256`, selects between them. A memory has a current content hash called `content_sha256`, and the parameter states which hash you expect to find.

**Send `expected_content_sha256` when the delete depends on what the memory says.** Suppose a cleanup job decides that a memory is obsolete, and something else rewrites that memory before the job gets around to deleting it. Passing the hash the job saw makes the delete go through only if the current `content_sha256` still equals it. Write the value as 64 lowercase hexadecimal characters.

**Leave it out when the memory should go regardless of its content.** Without the parameter there is no comparison, and the memory is deleted unconditionally.

| Request | Memory's current hash | Outcome |
|---|---|---|
| Parameter omitted | Any value | Memory deleted |
| Parameter sent | Equal to the value sent | Memory deleted |
| Parameter sent | Different from the value sent | HTTP 409, nothing deleted |

Code that uses the conditional form needs a branch for status 409, because the memory is still in the store after that response.

**Neither form removes the memory's versions.** After a delete, the List Memory Versions endpoint keeps returning them for as long as they are retained. Every version is kept for at least the version retention period, counted from when that version was written. The exception is deletion of the memory store itself, which ends that guarantee.